Citations recalled from training data are marked `[model knowledge — verify]` and those found by web search are marked `[web search — verify]`, because `verify` citations carry higher fabrication risk. License text read straight from the repo gets `[user provided]`, while other citations use `[OSI]`, `[SPDX]`, `[FSF]`, `[SFC/SFLC]`, `[Westlaw]`, or, when retrieved from a connector, the MCP tool name. None of these tags may be stripped or collapsed under the attribution rule of `/oss-review`, the license compliance skill in the ip-legal plugin of Anthropic's claude-for-legal repository.